Screenwriters using a plot-consistency tool can switch off "senior review" in the middle of a session. The developer added a setting that got the first request after the switch through, but left it off the requests that followed.

Senior review is the advisor tool on Claude's Messages API (beta), which lets the executor model consult a stronger advisor model. Removing or editing that tool invalidates thinking blocks in the history, and an executor that runs the prefix check can return a 400 error.

The way through is to set `thinking.block_binding.prefix_mismatch_behavior` to `"drop_block"`, which makes the API drop those thinking blocks. It belongs on the request with the edit and on all later requests in that conversation. The setting is in beta with its own header, and the advisor header is still needed for the old `advisor_tool_result` blocks. In the Python SDK:

```python
betas=["advisor-tool-2026-03-01", "thinking-binding-controls-2026-08-01"]
```